`max_tokens` is the output cap on a Claude API request, and raising it is a way to gain quality, not to save money. In Anthropic's tests at 64,000, cost per solved task did not go up. One coding benchmark saw up to 57 points more tasks solved, while another benchmark showed no gain. Latency was neutral.